**Q: Any numbers on how much time Anthropic's prior auth skill saves?**

Two figures appear in the SKILL.md of the `prior-auth-review-skill`, in the anthropics/healthcare GitHub repository. The first is a reduction in prior authorization review time from 30-60 minutes to under 5 minutes. The second is enabling auto-approval for 40-60% of clear-cut cases, a percentage that applies to clear-cut cases and not to all requests.

Both numbers are the skill's own stated value proposition for health insurance payers. The skill's README adds the condition that every AI-generated recommendation is a draft and requires human review and confirmation before it becomes a final decision.